Teachers using an exam-authoring tool let an agent rewrite a chemistry quiz again and again until it meets a grading checklist. Some of them cancel partway, and the developer wants the history screen to label those runs "Stopped by teacher."

In Claude Managed Agents (beta), this kind of rubric-graded iterate loop is an outcome, started with a `user.define_outcome` event. When `user.interrupt` reaches a session whose outcome is active, the agent halts and the interrupt also marks `span.outcome_evaluation_end.result: "interrupted"`. The history screen can key its label on that value. It is more informative than the turn's `stop_reason`, which is `end_turn` for interrupted and naturally finished turns alike.

The marking does not happen at a budget pause. When the session is held at its spending cap (`budget_reached`), the interrupt is accepted and ignored, so no `"interrupted"` result comes from it.